Server mode is the way to run Claude Code's Remote Control for more than one session at once. Remote Control links claude.ai/code or the Claude mobile app to Claude Code running on your own machine, and server mode, started with `claude remote-control`, lets a single process serve multiple concurrent remote sessions. Outside server mode, each Claude Code instance supports one remote session at a time.

```bash
claude remote-control
```